**Which plan lets you invite someone to a Claude doc by email?**

If you're on the Free plan and want to invite a friend to a doc by email, Claude Docs won't offer that, because invitations aren't available on Free. You can still share by link, which gives view-only access to whoever has it. Link sharing also works on Pro, Max, and Ultra. Among these four plans, the ones that add inviting people by email are Pro, Max, and Ultra.